**Needs that call for a Claude Code plugin manifest**

Suppose a Claude Code plugin has to ask its user for an API token, or keeps its hooks in `./config/extra-hooks.json` and not in the default directory, or wants a command whose text is written inline, or should publish a version and license. The standard layout cannot express any of these by itself. Prompted values (`userConfig`), relocated components, inline component definitions and metadata are each a reason for the author to add the otherwise optional manifest, `.claude-plugin/plugin.json`.